**Reviewing a colleague's stream handler before we enable async tools in Claude Managed Agents. It treats `agent.message` as the complete record of agent text, and on reconnect it starts from "now". Flag either?**

Flag both. In a Claude Managed Agents (beta) session with async tools, an `agent.message` event isn't guaranteed for all of the agent's text, so the handler shouldn't depend on it.

Starting from "now" skips any calls that the agent made while the client was away, and those still need answers. Disconnects are ordinary: a stream can drop, and the server can end it with no error after several minutes with no event. Have the handler record each call's ID before starting it, and its result before sending it, in storage that outlives the client.